The Output picker in a new Claude Desktop chat gained Google file types in v2.16120.0, released on 2026-09-29. From the picker, a user can create a Google Doc, a Google Sheet or a Google Slides deck. The option depends on having Google Drive connected. The same release also fixed the Google pane showing "Owner unknown".